A JWT-SVID is the short-lived JWT that Idira Secure Workload Access (SWA) issues to a workload, which exchanges it for a Claude API access token through Workload Identity Federation. Decoding one shows which claims SWA issues, and the decoding is done where the workload runs. In Kubernetes, use `kubectl exec` in the application container. On VMs and bare metal, run the command as the workload's user. Because a JWT-SVID is a live credential, never paste it into a web-based decoder.